A real-estate listing tool resends refused requests to a second Claude model, and its developer can't work out why the credit token keeps being rejected. She has compared both bodies and both `anthropic-beta` headers without finding a difference. She drafts a support message containing only a pasted error line.

For a problem with fallback credit, support should receive the request IDs of two calls: the refusal and the retry. Fallback credit is the beta Claude Platform feature (header `fallback-credit-2026-07-01`) that lets a refused request be retried on another model without paying to cache the conversation twice. The token arrives with the refusal and is presented on the retry, so both calls are part of the problem.

Before sending her message, she should add the request ID of the refused call and the request ID of the retry. Logging the ID of each call in the tool keeps the pair available next time.